**Deciding whether an MCP client can keep loading all tools**

The share of the context window taken by tool definitions decides how a Model Context Protocol (MCP) client should present tools to the model. If there are few tools and their definitions fill only a small portion of the window, the client can simply load every one of them. When the definitions grow to a significant portion of the available context, the client should move to loading them on demand, the pattern known as progressive discovery.